`client.beta.organization.users.sign_out` is the Python SDK method for the beta Admin API endpoint that signs a Claude Enterprise member out on all browsers and devices. The request has no body; its input is the member's `id`, which the List members endpoint (`GET /v1/organizations/users`) returns. A successful call returns 200 with the member object, and the role and other fields in it are unchanged.

```python
client = anthropic.Anthropic()

user = client.beta.organization.users.sign_out("user_01AbCdEfGhIjKlMnOpQrSt")

print(f"id: {user.id}")
```